**Q: After `client.files.download` in the Anthropic Python SDK I grab the bytes with `.content`, and a file's size is `info.size`. Right?**

Both names are the ones that the Claude Skills Cookbook tells you to avoid. Its Files API examples carry two comments on exactly these points: "Use .read() not .content" for downloaded data, and "Use size_bytes not size" for the metadata returned by `retrieve_metadata`.

The cookbook's version looks like this:

```python
content = client.files.download(file_id="file_abc123...")
with open("output.xlsx", "wb") as f:
    f.write(content.read())  # Use .read() not .content

info = client.files.retrieve_metadata(file_id="file_abc123...")
print(f"Filename: {info.filename}, Size: {info.size_bytes} bytes")  # Use size_bytes not size
```

So call `.read()` on the download result to get the binary content, and read `size_bytes` from the metadata object to get the size in bytes.